**Our MCP tunnel page lists a Beta token. Does that mean we're stuck on an alpha chart?**

Not necessarily. In Claude Enterprise, a **Beta token** or the message "Use connect tokens for this tunnel" fits two starting points:

- The install runs a `3.0.0-alpha` release of the Helm chart. Follow the procedure for upgrading an alpha release.
- The install runs release 3.0.0 or later and got there from alpha. Follow the standard upgrade to a new release.

The page looks the same in both cases, so the release your install runs decides it. Go by the banner or token rather than the **Beta** badge, and work through the research preview checks first. One of those checks says that on release 3.0.0 or later you shouldn't rotate the Beta token for an upgrade, since that disconnects the tunnel clients using it.